An on-call engineer sees a service slow down after a release and has a pile of logs to read. He suspects the database is being called far more often than before and wants to know what evidence would confirm it.

Anthropic's "Ship Your First Managed Agent" workshop includes a mock record, INC-2101 (2026-02-11), that shows how its fictional team spotted an N+1 query regression, where one query per request becomes one query per item. The same SQL line appeared 10 to 20 times per request id:

```sql
SELECT ... WHERE cart_id = ?
```

Two signs mattered in INC-2101. The identical statement repeated under a single request id, so each request was issuing it again and again. The repetition also started at the deploy timestamp, which pointed to the released change, commit 5d0c7aa. The engineer can group log lines by request id and compare when repeats begin with the deploy time.